**Invoice history in the Console**

Invoice history is where the Console lists Claude API invoices, and it is available to users who hold the Admin or Billing role. After logging in with one of those roles, a user finds Invoice history and chooses between two actions. "Download" saves the invoice directly. "View" opens the invoice in a new Stripe tab, and it can be downloaded from that tab.